The error that Anthropic can't check the bucket's setup can appear when you save a workspace using Enterprise Frontier Safeguards (beta) customer-owned storage on Amazon S3. It shares a remedy with an error that says only that workspace settings failed to update. Check that your bucket is still selected under both **Sealed Safety Data storage** and **Safety Case and Transcript storage**, then save again. If the error comes back, contact your Anthropic account team.